Many routine people tasks in a Claude Enterprise (claude.ai) organization can run from a program: inviting a new hire, taking back an invite, finding a colleague's record from an email address, updating a role, or reorganizing groups and their membership. A program can also remove a member, sign a member out everywhere without removal (a beta capability), and view the custom roles that the organization has defined. All of this is done with the user management endpoints of the Claude Admin API.